# Design Note: Where a Child-Safety System Prompt Fits

**Context.** Our product incorporates Anthropic's API, and minors interact with it directly. This note records how we intend to treat safety tooling that comes from Anthropic.

**What Anthropic may supply.** Anthropic may make available technical measures meant to tailor product experiences for certain end users, minors among them. Its example is a child-safety system prompt, meaning a system prompt provided by Anthropic with child safety as its purpose. The wording is "may," so our design cannot depend on any particular measure being on offer.

**Decision.** If Anthropic provides a child-safety system prompt, we implement it, as organizations serving minors should. We treat it as one part of a comprehensive suite of safety measures and never as the only safeguard.

**Reasons.**

- Technical measures from Anthropic are helpful but not infallible. They are meant to be used in conjunction with the organization's own safety features.
- Anthropic's guidelines for organizations serving minors expect us to add features tailored to our own use case. We are best situated to understand the specific ways our end users may interact with the product.

**What we build alongside it.** Two of the measures that Anthropic suggests are direct companions to the prompt:

- Content moderation and filtering, to block inappropriate or harmful content.
- Monitoring and reporting mechanisms, to identify potential issues and address them.

**Rejected alternative.** We considered shipping with the child-safety system prompt alone. That design leaves nothing behind the prompt when it falls short, and it omits the tailored features that are our responsibility to add.